A restart script for a fitness-plan drafting agent has an odd effect. It runs in the same shell that its author uses for `ant` commands, and afterward the local server sends its model calls to itself.

Docker Compose passes the shell's Anthropic variables on to the self-hosted Claude Managed Agents server. In that shell, `ANTHROPIC_BASE_URL` is `http://127.0.0.1:8400` and `ANTHROPIC_API_KEY` holds the server API key. Running `docker compose up` there makes the server call itself instead of the Claude API.

The script can drop those values by putting a prefix in front of each `docker compose` command:

```bash
env -u ANTHROPIC_BASE_URL -u ANTHROPIC_API_KEY -u ANTHROPIC_AUTH_TOKEN docker compose up --build -d
```

The prefix keeps the shell's values from reaching the server. When working by hand, two terminals do the same job: one for `docker compose`, and one for `ant`.